San Diego surfers are the audience for a weekend-trip agent, yet its searches surface beaches on other continents, and the long travel guides it opens crowd the conversation. Neither problem concerns which sites are allowed, and Claude Managed Agents (beta header `managed-agents-2026-04-01`) has a separate setting for each.

`user_location` belongs on the `web_search` entry of the agent toolset and localizes search results. `max_content_tokens` belongs on the `web_fetch` entry and caps how much fetched page content enters the context; it must be a positive integer. In Python:

```python
tools = [
    {
        "type": "agent_toolset_20260401",
        "configs": [
            {
                "name": "web_search",
                "user_location": {
                    "type": "approximate",
                    "country": "US",
                    "timezone": "America/Los_Angeles",
                },
            },
            {"name": "web_fetch", "max_content_tokens": 50_000},
        ],
    }
]
```

Pass this as `tools` to `client.beta.agents.create`. Both entries can carry a domain list alongside these settings.